Accuracy, quality and safety features were the three reasons behind Zoom's choice of a model to add to its AI Companion assistant, and each matched the company's commitment to responsible AI. The developer's emphasis on safety and human-driven development also fit Zoom's own approach. By the account in Anthropic's case study on Zoom, the model selected on those grounds was Anthropic's Claude.